When all model calls from a self-hosted Claude Managed Agents server fail, one cause is a provider or proxy that refuses the `metadata.user_id` field, which can't be turned off. The field carries a single identifier for every call, or `cma-server` if you haven't chosen one. An identifier that you choose is printed in the startup log. On `anthropic`, on `foundry`, or on `gateway` with `format: anthropic-messages`, you choose it through `inference.metadata.user_id` (`CMA_INFERENCE__METADATA__USER_ID`); other providers don't use that setting.